`Basis: assumed` is the tag that marks a plant value recorded as a guess in the Plant context tables read by quote-build, a skill of the Claude for Manufacturing plugin. When such a value accounts for more of an hours gap than the variance threshold, the skill names it as a driver of that gap and shows the tag. Its illustration is a 0.5 min tool change applied fourteen times, which is seven minutes a piece; if the measured value is 0.15 min, the assumption explains most of a 36% gap.